**How can I tell whether a Claude API default changed recently, and when?**

*I've maintained this integration for a while and suspect that a parameter or default was altered. I want a dated record to check against.*

Check the Claude Platform release notes:

```bash
curl https://platform.claude.com/docs/en/release-notes/overview.md
```

Their entries carry dates and record additions and changes to models, features, parameters and defaults. Read the recent entries for the parameter or default that you suspect, then compare the entry's date with the time you first noticed something different. The `.md` ending makes the URL return Markdown. The same page is the one to consult when you want to learn whether a new model or feature has been added.